The schedule for an early-stage vaccine programme shows weeks set aside for choosing targets by experiment. The project manager responsible for it asks whether that step could be shortened.

Basecamp Research claims it can. The company says that EDEN-Immunogenicity reduces weeks of empirical target selection to a single workflow. EDEN-Immunogenicity is the vaccine target prioritisation capability of the EDEN by Basecamp Research connector, which gives Claude access to the company's biological foundation model, EDEN. It predicts the probability that a protein-coding antigen will trigger an immune response.

When the manager raises this with the scientists, the time saving should be presented as Basecamp Research's own claim, alongside the condition that the connector is for research use only.